What decides which resources a Claude API request can touch? With a Developer API key, the key's type and scope settle where the request runs. With Claude Models on Google Cloud (Anthropic managed) or Claude Platform on AWS, such key types don't apply, so the request states its own destination. Either way, unless the call is organization-level, as Admin API calls are, it is confined to a single container of resources and can't see beyond it. That container is the workspace.